# Glossary: terms behind Compliance API delete and rate-limit errors

These entries cover words that come up when a delete request to Anthropic's Compliance API fails.

**Shared limit.** The allowance of 600 requests per minute that belongs to a parent organization. It is a single pool: a request to any `/v1/compliance/*` endpoint draws from it, whichever key sends it. The keys in the pool are the Compliance Access Keys and the Admin API keys of every linked organization.

**Standalone Claude Console organization.** A Console organization with no parent. The 600 requests per minute apply to the organization directly, and its Admin API keys share them.

**Delete budget.** A separate allowance held by the parent organization. Deleting a project or a file in the new projects experience can exhaust it, and the API then returns a 429. It is distinct from the shared limit, so a 429 on such a delete does not prove that 600 requests were sent in the last minute.

**Classic project.** A project whose `is_coordinated` value is `false`. It cannot be deleted while chats are attached to it.

**Project has attached chats.** The 409 that `DELETE /v1/compliance/apps/projects/{project_id}` returns for a classic project that still has chats. The message reads:

```text
The "claude_proj_01KGp4eZNug9ri4kE35RSppq" project cannot be deleted as it has chats attached to it. Delete or detach all chats, and try deleting the project again.
```

To clear it, send `DELETE /v1/compliance/apps/chats/{claude_chat_id}` for each chat and then repeat the project delete. Those chat deletes are `/v1/compliance/*` requests too, so each one counts toward the shared 600.